`list_organizations`, `list_projects` and `use_logrocket` are three of the six tools in the LogRocket plugin for Claude Code. The first two are discovery tools, meant for finding out which LogRocket resources the user has. The third, `use_logrocket`, has a different job: it handles broad queries written in natural language.